A wedding-planning agent reads guest lists and vendor calendars through two outside tool servers, connected over MCP. On the day its developer switches the container to deny-by-default traffic, new runs are refused with a 400 that names both servers' hosts.

Claude Managed Agents checks this at session creation. When the environment (the reusable container template) uses `limited` networking, an agent's declared MCP servers must be allowed, or creating the session fails with a 400 naming the blocked hosts. One fix permits all of the agent's configured MCP endpoints without listing them:

```json
{ "networking": { "type": "limited", "allow_mcp_servers": true } }
```

The other fix adds each server domain by hand:

```json
{ "networking": { "type": "limited", "allowed_hosts": ["guests.example.com", "vendors.example.com"] } }
```

`allow_mcp_servers` defaults to `false`. Unlike the flag, entries in `allowed_hosts` also make those hosts available to `web_search` and `web_fetch`.